**Q: Research preview MCP tunnel, Helm chart 2. Can't find its tunnel client image. Where is it?**

There isn't one. Helm chart 2 from the MCP tunnels research preview has a proxy image, `mcp-proxy`, but it comes with no tunnel client image.

You may be comparing it with the current MCP tunnel release for Claude Enterprise, which ships two images:

- `tunnel-gateway`, the proxy
- `tunnel-client`, the tunnel client

Don't try to obtain the newer images by switching the old install's chart. A chart 2 tunnel can't be upgraded in place, and with Argo CD or `helm template` nothing stops chart 3 from replacing the old install. Set up a new tunnel beside the old one, move members to new connectors, and then stop the old install.